**Fields inside tool_parameters on Claude Code's tool_decision event**

*Q: I'm writing a parser for `tool_parameters` on `claude_code.tool_decision`. Can I assume every `Bash` event has the same keys?*

No. With `OTEL_LOG_TOOL_DETAILS=1`, the JSON string in this Claude Code OpenTelemetry attribute varies by tool:

- Bash tool: `bash_command`, `full_command`, `timeout`, `description`, `dangerouslyDisableSandbox`
- MCP tools: `mcp_server_name`, `mcp_tool_name`
- Skill tool: `skill_name`
- Agent tool, or the legacy Task tool: `subagent_type`

The catch is the desktop app's workspace bash tool. Its `tool_name` is also `Bash`, yet it carries just `bash_command`, `full_command` and `timeout`. Treat `description` and `dangerouslyDisableSandbox` as optional when `tool_name` is `Bash`.